An LLM gateway can route and schedule Claude Code traffic based on a classification of each request. Claude Code supplies that classification in what are called gateway hint headers, available in v2.1.273 and later versions. If your gateway reads those headers, add `CLAUDE_CODE_GATEWAY_HINT_HEADERS` to the configuration you distribute so that developers' sessions send them.